**`common_area_calling_plan` scopes in Zoom Phone**

`common_area_calling_plan` names the resource in the Zoom Phone granular OAuth scopes for calling plans on common areas. In the granular scopes reference of the partner-built Zoom plugin (repository anthropics/knowledge-work-plugins), "Assign calling plans to a common area" takes the `write` scope, and "Unassign a calling plan from the common area" takes the `delete` scope, each in `:admin` and `:master` forms.

```
phone:write:common_area_calling_plan:admin
phone:write:common_area_calling_plan:master
phone:delete:common_area_calling_plan:admin
phone:delete:common_area_calling_plan:master
```